**Building an admin form for Claude Managed Agents spending caps, with a Java backend. What inputs does the max-cost field need, and should currency be a dropdown?**

The field is `max_list_cost` inside the session's `budget`, spelled `maxListCost` in Java and PHP and `MaxListCost` in C# and Go. It holds two values. The first, `amount`, is a whole number of US cents written as a string, so $5 is `"500"`. The second, `currency`, currently supports only `USD`, so a dropdown would have a single entry. C# and Go capitalize them as `Amount` and `Currency`. If your form collects dollars, convert to cents before sending. In JSON form, a $5 ceiling in the Managed Agents beta looks like this:

```json
{"amount": "500", "currency": "USD"}
```